**Recognizing a successful file deletion in the Claude API**

Status 200 together with a small JSON object is the sign that the Claude API has deleted a file. The object repeats the deleted file's ID and labels the result, as in `{"id": "file_011CNha8iCJcU1wXNR6q4V8w", "type": "file_deleted"}`. Code that handles the reply can read `id` to see which file was removed. This is the success response of the Delete File endpoint, which is called with `DELETE /v1/files/{file_id}`.